**Q: My understanding is that clinical-note-extract treats a redacted or garbled value differently from one that's simply missing. Is that correct?**

A: Yes. The clinical-note-extract skill in Anthropic's anthropics/healthcare repository has a separate case for when a span (the passage of the note that addresses a variable) is present but unreadable, redacted or ambiguous. The value stays null, the unclear text is kept in `span`, and the reason is `mentioned_unclear`:

```json
{"name": "...", "value": null, "span": "<the unclear text>", "null_reason": "mentioned_unclear"}
```

A variable with no candidate text in the note instead gets `"null_reason": "not_mentioned"` and no span. The two reasons separate a note that never raised the topic from one that raised it in a form that could not be read with confidence.